**Q: Someone mentioned ViBench to me. I assumed it's a private test that Replit keeps in-house. Is that right?**

No, ViBench is public. It is a vibe-coding benchmark from Replit's team: it deals with apps that a model generates, and what it scores is whether the generated app works. Michele Catasta, President & Head of AI at Replit, presented it in his Code with Claude session on evaluating and improving Replit Agent. The session's description credits ViBench with closing a gap it says most teams shipping AI products face, namely that they can't build evals (tests of model performance) that predict how a model will actually perform in production.